When Claude Tag channel sessions or routines in Slack get blocked on actions that normally pass, API calls for example, an Enterprise admin should look at **Model access** on `claude.ai/admin-settings/models`. A permission checker reviews every action before Claude takes it. With the checker's model turned off, those actions are stopped unless they're named in an auto mode allow rule, which pre-approves them. The model has to stay on even if no channel, workspace, or organization setting selects it, and it is Claude Sonnet 5.